**Q: My application already emits its own OpenTelemetry traces. How do I get Claude API spans to show up as part of them, and what will the hierarchy look like?**

Make the Anthropic SDK call while one of your own spans is active. A span is one unit of work in a trace, and spans nest. Calling the SDK from inside yours produces three levels:

1. Your application's span is the outermost.
2. The SDK span sits inside your span.
3. The Claude API span sits inside the SDK span.

In Go, pass the context returned when you start your span to the SDK call. Also register `otel.SetTextMapPropagator(propagation.TraceContext{})`, because OpenTelemetry for Go has no default propagator and API spans can't join without the `traceparent` header.